**Q: I'm new to Pinecone and following the Claude example that searches Amazon products by keyword. Once a keyword is embedded, how do I search with it, and how many hits come back?**

Three hits per keyword. The Claude Cookbook's Pinecone RAG (retrieval-augmented generation) tutorial, from February 18, 2024 and written for claude-2.1, runs this Python call for each keyword:

```python
search_results = index.query(vector=query_embed.embeddings, top_k=3, include_metadata=True)
```

`index` is the connected Pinecone index, and `query_embed.embeddings` is the keyword's voyage-2 embedding from Voyage AI. Setting `top_k=3` asks for the 3 most relevant matches. With `include_metadata=True`, each match arrives with its stored metadata, which is where the product description text lives. The tutorial's earlier search on the raw question used `top_k=5`; the per-keyword searches use 3.